Twelve tools, each starting with `fetch_`, make up the toolset for working with a Paytm merchant account from Claude. They are `fetch_order_status`, `fetch_all_orders`, `fetch_order_by_transaction_id`, `fetch_payment_links`, `fetch_transactions_by_link_id`, `fetch_refunds`, `fetch_refund_status`, `fetch_settlement_orders`, `fetch_settlements_by_date`, `fetch_payment_options`, `fetch_card_bin_details` and `fetch_subscription_status`. No tool in the set uses any other prefix. All twelve come from Paytm Payment Gateway, a listing on the Claude marketplace that connects a merchant's Paytm account to Claude.